**Q: New to this plugin. When research turns up thin in the middle of a privacy assessment, what choices am I actually given?**

The pia-generation skill in Anthropic's claude-for-legal privacy-legal plugin scripts the reply for when the configured legal research tool returns few or no results. Claude is told to say how many results came back and offer four options:

> "The search returned [N] results from [tool]. Coverage appears thin for [regime / question]. Options: (1) broaden the search query, (2) try a different research tool, (3) search the web — results will be tagged `[web search — verify]` and should be checked against a primary source before relying, or (4) flag as unverified and stop. Which would you like?"

The bracketed placeholders stand for the result count, the tool and the regime or question.